**I'd been planning a "router" agent to decide which verdicts go to a second review in my Claude Code workflow. Do I need one, and how do I get parseable verdicts?**

You don't need an agent for that routing. A dynamic workflow is a JavaScript script, and plain JavaScript between phases costs zero tokens. Filtering, deduplication, merging and loops all run as exact code. In the Claude Cookbook fact-check example, sending only the "confirmed" verdicts on to skeptic agents is this kind of free logic.

For parseable results, use the `schema` option. The script spawns each subagent with `agent(prompt, options)`, and a JSON schema in those options forces the agent to return structured output such as a verdict. Claude writes the script, so ask for "structured output" in your prompt. An agent can exhaust its structured-output retries, which fails that stage.